Anthropic's article "Build responsive web layouts" (October 10, 2025) describes the usual approach to responsive design as a loop. Most developers, it says, write base styles, add media queries (CSS rules that apply at given viewport widths) for common breakpoints, test manually across devices, fix whatever breaks, and then start again. The article grants that the process works. It also notes that the loop consumes significant time, that edge cases still slip through, and that layout failures typically show up during late-stage testing or in production.